Tenants ask a property management chatbot about a leaking tap, and it searches lease documents instead of repair tickets. The company's remote servers expose tools called `search`, `lookup` and `find`, each described as "Gets data."

The chatbot uses `claude-opus-5-6` with the MCP connector, the Messages API beta that calls tools on remote Model Context Protocol (MCP) servers. When many tools are available, Claude chooses among them by their names and descriptions, and these three give it almost nothing to tell apart. Clear, specific descriptions improve selection accuracy, so the team should rewrite them on its servers. A tool named `search_repair_tickets` and described as "Finds open maintenance tickets for a given apartment" states plainly when it applies. If the set grows to dozens of tools across several servers, `defer_loading` together with the Tool search tool is worth considering as well.